"This skill should be used when..." is the phrasing Anthropic's plugin-dev toolkit prefers over "Use this skill when..." for a Claude Code plugin skill, because its advice is to write skill metadata in the third person. Wording matters here since, by the toolkit's account, whether Claude picks up a skill depends on that metadata, so it should say precisely what the skill does and when it applies. The metadata in question is the `name` and `description` in the YAML frontmatter of `SKILL.md`, and the advice comes from plugin-dev's skill-development skill.